Asked which engineering team members exceeded their Q3 travel budget, `claude-sonnet-4-6` began the Claude Cookbook's traditional tool calling run by both explaining and acting. It wrote that it would start by getting the list of engineering team members, and the same Claude API response requested the `get_team_members` tool with `{"department": "engineering"}`. That request's ID was `toolu_01LuouuJYp1sSvBe2Du7EG7v`, and the tutorial's Python visualization helper showed the caller as "model (direct)". This mix of a text block and a tool use block arrived with the stop reason `tool_use`.